**`cursor_position`, `left_click`, `key`, `type_`: TypeScript method names**

`cursor_position`, `left_click` and `key` are method names that match their tool names exactly in a TypeScript subclass of `BetaAbstractComputerToolset20260801`, the beta class for Claude's computer use tool. The `type` tool departs from the pattern: its method is `type_`. Declare each tool as a class method, never as an arrow-function field. The `display` below is your own desktop wrapper.

```typescript
protected override async type_(
  ctx: BetaToolsetCallContext,
  input: BetaComputerTypeInput
): Promise<void> {
  await this.display.type(input.text);
}
```